Two museums share a collections search tool that asks Claude about exhibition catalogs. One museum uses Amazon Bedrock (bedrock-runtime), and the other uses Claude Models on Google Cloud (Google managed). The developer wants one way of handing over a catalog that suits both.

The two platforms have the same terms for PDF support: it is available for all models through the Messages API, with base64 sources only. A base64 source puts the encoded file in the request itself, so the catalog travels inside a `document` content block and not as a `file_id` reference. With `pdf_data` holding the base64-encoded catalog, the user message's content looks like this in Python:

```python
content = [
    {
        "type": "document",
        "source": {
            "type": "base64",
            "media_type": "application/pdf",
            "data": pdf_data,
        },
    },
    {"type": "text", "text": "Which works in this catalog are on loan?"},
]
```

Very large catalogs can be split into chunks when needed.